`/ip-legal:takedown`, a skill in the ip-legal plugin of Anthropic's claude-for-legal repository, is for drafting only and does not submit DMCA notices. The user submits through the service provider's designated channel. The skill notes which intake path is expected, but it does not pick the service provider's intake form for the user, and it does not auto-submit.